Sometimes the string a program executes in the Anthropic Sandbox Runtime is a wrapper around the real command, for example `source <snapshot> && eval '<cmd>'`. In that case the caller wants each violation's `command` field to show `<cmd>`, and wants the command patterns in `ignoreViolations` tested against `<cmd>` too. Supplying the represented command as `commandText`, together with the per-invocation `commandId`, in the fifth argument of `wrapWithSandbox` achieves both:

```typescript
{ commandId: invocationId, commandText: rawCommand }
```